`user.define_outcome` can be sent in Claude Managed Agents (beta) even when nobody supplied grading criteria, because the task description is enough to draft its required `rubric`. The draft has 5-10 concrete criteria on the artifact's format, required content and quality floor. In Python it is commented as a starter rubric to tune:

```python
{
    "type": "user.define_outcome",
    "description": "Build a DCF model for Costco in .xlsx",
    # starter rubric: tune these criteria
    "rubric": {"type": "text", "content": RUBRIC_MD},
}
```

A missing rubric is never a reason to omit the outcome.